**Pinning the project and workspace in Java, Go or C# code**

Sometimes an application should use a fixed project and workspace whatever the machine's environment says. The beta SDK clients for Claude Models on Google Cloud (Anthropic managed) allow this, because values supplied in code beat environment variables. A Java developer chains two calls onto the backend builder:

```java
GoogleCloudBackend.builder().fromEnv()
    .project("orders-app")
    .workspaceId("wrkspc_...")
```

For the same result, a C# developer sets `Project` and `WorkspaceId` on `GoogleCloudClientOptions`, while a Go developer sets `Project` and `WorkspaceID`, with both letters of `ID` capitalized.